To keep repository settings out of his sessions, Kwame, a game developer, launches Claude Code like this:

```shell
claude --setting-sources user --add-dir ./shared
```

A plugin that `./shared` enables never loads. The `--setting-sources` flag chooses which groups of settings files the session loads, and with only `user` on, Claude Code reads neither `.claude/settings.json` nor `.claude/settings.local.json` in the added directory.

Kwame should find which file sets the plugin to `true` under `enabledPlugins` and widen the flag to match. If the entry is in `settings.json`:

```shell
claude --setting-sources user,project --add-dir ./shared
```

If it is in `settings.local.json`:

```shell
claude --setting-sources user,project,local --add-dir ./shared
```

Claude Code v2.1.319 or later has a further condition: in an interactive terminal session it skips those `true` entries until he saves trust for `./shared`, which he does by starting a session there and accepting the workspace trust dialog.